**Q: I assumed a custom tool's `input_schema` in `anthropic_beta_bedrock_agent` would be a nested object with one attribute per parameter. Is that how it's typed?**

No, its type is String. In the Anthropic Terraform provider's `anthropic_beta_bedrock_agent` data source, which retrieves a Managed Agents agent on Amazon Bedrock, `tools.custom.input_schema` holds the JSON Schema for the custom tool's input parameters as a single string value. It has no nested schema of its own, which sets it apart from the neighbouring `tools.custom.permission_policy`, whose type is Attributes. Like the other `tools.custom` attributes (`name`, `description` and `permission_policy`), `input_schema` is read-only in this data source.